The heartbeat and other upkeep connections of a self-hosted Claude Managed Agents server on `store.backend: postgres` normally use the same connection string as the server's main database access. That main string must be supplied, since none is built in, and it lives in `store.database_url` (`CMA_STORE__DATABASE_URL`). To send only the upkeep connections through a different string, set `store.control_database_url`, or its variable `CMA_STORE__CONTROL_DATABASE_URL`.